**Rebuilding the typing animation for a finished session**

*I'd like a playback view for old Claude Managed Agents sessions that shows the reply appearing piece by piece, exactly as it did live. Can I pull the chunks from the events endpoint?*

The chunks aren't there to pull. `event_start` and `event_delta`, the two preview events of the beta event deltas feature, are never persisted and exist only on the live stream. Calling `GET /v1/sessions/{session_id}/events` returns the session's event history without them, and no session thread's event history contains them either. For the reply's text, read the buffered `agent.message` event, which is the authoritative record of what the agent said. A playback view built from history has whole messages to work with, and the original delta sequence can't be requested again.